Requests for a newly approved museum keep bouncing at an audio-guide scriptwriting vendor, even though each one carries the museum's approved user profile ID and none is the vendor's own traffic. The responses are 400 errors with `human_review_exemption_not_approved`.

On Claude Platform, this is an approval error from a workspace with Enterprise Frontier Safeguards (EFS) on. Two of its possible causes involve the customer's `storage` and `human_review_exemption` features, so the developer reads both values.

If either one is still `inactive` after a few minutes, the fix for an inactive feature applies. It begins with checking whether the customer was marked while the vendor had only the zero data retention (ZDR) terms.

If both read `active` and refusals continue a few minutes later, the vendor asks its Anthropic account team.